**Easy isolation, harder hosting**

One container, one blast radius: agents built with the Claude Agent SDK are simple to isolate from each other. The trade-off is that hosting them takes distributed-systems work and is not solved by a pip install. Both traits come from the same design. The OpenAI Agents SDK and Google ADK are in-process SDKs that treat an agent as an object created within your web server, whereas the Claude Agent SDK makes each agent a process.